**Where to put skills so a Managed Agents session finds them**

A team that keeps an agent's skills alongside its code on GitHub can have them picked up automatically. When a Claude Managed Agents session that mounts the repository begins, any skills in one particular folder are detected, and the agent can use them during that session. The behavior was released on August 7, 2026. The folder must sit at the root of the repository and is named:

```
.claude/skills
```